# How to set up a weekday Slack summary in Claude

This procedure uses the unified Claude experience, in which chat and Claude Cowork share a single conversation. It's available on Pro, Max, and Ultra plans, and on Team and Enterprise plans where **Chat and Cowork unified** is turned on.

1. **Connect Slack.** Open **Customize > Connectors**, at claude.ai/customize/connectors. Some sidebars show **Plugins** or **Explore** instead, and you connect apps there if yours does. Once connected, an app is available to Claude during a task, so Claude can look up the messages and files it needs. Google Drive, Gmail, and Microsoft 365 are other examples of apps you can connect.

2. **Ask for the schedule in the message box.** For example: "Every weekday at 8 AM, summarize new messages in my team's Slack channels." Claude runs the task each weekday morning and writes a fresh summary every time.

3. **Turn your computer off if you like.** Scheduled tasks can run in the cloud, which lets them continue while your machine is shut down. One-time work behaves similarly: a more involved task keeps going in the cloud after you close your laptop or leave the page, and its result is waiting in the conversation. The exception is any task that requires files or apps on your own computer. Claude Desktop has to remain open for those.

4. **Change the task later.** On the web or in Claude Desktop, select **Scheduled** in the left sidebar or under **Explore**, or go straight to claude.ai/scheduled-task. Then open the task you want to edit.